**Worked example: asking for as much output as fits**

A developer sends Claude a very large input and does not know its exact size in tokens. The Messages API lets the request ask for the maximum possible output anyway, because it reports when the model's context window fills up. The signal is the stop reason `model_context_window_exceeded`.

```python
client = anthropic.Anthropic()

response = client.beta.messages.create(
    model="claude-opus-5-6",
    max_tokens=20000,
    messages=[
        {"role": "user", "content": "Large input that uses most of context window..."}
    ],
)

if response.stop_reason == "model_context_window_exceeded":
    print("Response reached model's context window limit")
```

The number 20000 is deliberate. The Anthropic Python SDK requires streaming once `max_tokens` goes above about 21k, and this call does not stream, so it stays below that line.

If the `if` branch runs, generation met the context window limit before it met `max_tokens`. The output is valid, but the window limited it, so the application treats it as truncated.

Model version determines whether any setup is needed. Claude 4.5 and later models can return this value with no beta header. For an earlier model, the request adds the beta header `model-context-window-exceeded-2025-08-26` to enable it.

A different stop reason, `server_timeout`, also marks a truncated response, but for another cause: the API ended the request at or before its server timeout, leaving only complete blocks in `content`. The call above cannot receive it, because that value goes only to requests that enable Resumable Messages, a beta in which one turn can span several requests.